**Argument order for `anthropic.File()`?**

*Two of the parameters are strings and I keep second-guessing myself. Also, what happens in the Go SDK if I skip the helper?*

Reader first, file name second, content type third:

```go
anthropic.File(file, "custom-name.json", "application/json")
```

The Anthropic Go SDK sends uploads as a multipart form part, and this helper sets that part's file name and content type together.

Pass a bare `io.Reader` instead and the SDK looks at the methods that the reader has. The file name comes from a `Filename()` or `Name()` method, and it is empty when neither exists. The content type comes from a `ContentType()` method, and it falls back to `application/octet-stream` when the reader lacks one.